**Q: Newbie question. People debugging the Safety Cases API keep saying "message read." What is that, and where do I go when my error isn't one of the usual ones?**

A message read is a request to read a flagged message through the Safety Cases API. The term matters because troubleshooting starts from what the API returned and which request returned it. A 404 on a message read, for example, has different checks from a 404 when you list Safety Cases.

Safety Cases API troubleshooting covers a specific set of symptoms: 400, 401, 403, 404, 429, and 503 errors, plus message reads that return no content. For an error outside the listed symptoms, use the Compliance API's error-handling guidance.